`run_agent_without_ptc(user_message)` is the traditional tool calling baseline in the Claude Cookbook tutorial on programmatic tool calling (PTC), published November 24, 2025. Written with the Anthropic Python SDK, the function first adds the user's text to a `messages` list. It then enters a `while True` loop that calls the Claude API and branches on `response.stop_reason` after every response.

```python
def run_agent_without_ptc(user_message):
    messages.append({"role": "user", "content": user_message})
    while True:
        response = client.beta.messages.create(
            model=MODEL,  # "claude-sonnet-4-6"
            max_tokens=4000,
            tools=tools,
            messages=messages,
            betas=["advanced-tool-use-2025-11-20"],
        )
        if response.stop_reason == "end_turn":
            ...  # return the final answer
        if response.stop_reason == "tool_use":
            ...  # run the tools, append the results
        else:
            ...  # report an unexpected stop reason and return
```